**Why the earlier MCP `EnumSchema` was revised**

Under the earlier `EnumSchema` of the Model Context Protocol (MCP), a user answering an elicitation could pick just one value from an enumerated list, and any schema object that later adopted `EnumSchema` would have inherited that restriction. The schema also gave values their display titles by a method outside the standard. These two issues, single selection and non-standard titling, formed the motivation for SEP-1330, the proposal created on 2025-08-11. It describes the situation at that time, and the current MCP specification holds the authoritative requirements.